**The model check has no error setting**

The model check in Claude API preserved thinking tests whether the current model reads a replayed `thinking` block from the model that produced it. It offers no option to raise an error. As of 2026-09-03, a block that the current model cannot read is dropped from that request, and the request itself is not rejected. For example, when blocks from Claude Fable 5.1 are replayed to Claude Opus 5, the API leaves them out of the call and returns 200.